JSON outputs (`output_config.format`) and strict tool use (`strict: true`) are the two forms of structured outputs in the Claude API, and they fit with most other request features. Extended thinking, streaming, token counting and the Batches API all work alongside them. Two features do not: message prefilling and citations. A request that asks for citations and structured outputs at the same time is rejected with a 400 error.